A shopping agent that has no charge method in its backend interface cannot take payment on its own; its checkout tool only shows the cart with a button for placing the order. That design extends to refunds, payments, order placement, price changes, and campaign launches, each of which finishes in a step the harness code controls, so that no tool call from the model moves money or alters the business. Anthropic's September 2, 2026 commerce agents guide names this rule "the model stages; a person or a policy applies."